Claude Duet, Anthropic's proactive agent, runs on iOS, Android, Mac, and the web. All Pro, Max, Ultra, and Team subscribers can use it, with a regional exception: it is not available in the EEA, the UK, or Switzerland. In its December 10, 2026 announcement, Anthropic said it was working to add support in those places.